**Lecture notes: three sizes of stop in Claude Managed Agents**

Claude Managed Agents is in beta and uses the header `managed-agents-2026-04-01`. With async tools, the agent's scripts and the tool calls they make can stay open while a client keeps managing the session: it can message the agent, request a report, end work early, or reconnect. All of this assumes a session and a client that answers the session's tool calls. These notes sort the ways of ending work by how much each one ends.

**One call.** A custom tool call is answered by the client's code, so the client ends it. It halts its own work first, then sends a `user.custom_tool_result` event with `is_error` set to `true` (`isError` in Java and PHP, `IsError` in C# and Go). The text states that the client stopped the call and whether the outcome is known. Only the script that made the call receives the error, and the agent's other scripts carry on. The client picks its own time limit for each call it answers, and because the agent might call the tool again, a repeat must be safe. A call still waiting for confirmation is denied instead.

**One script.** Here the agent does the stopping. It can list the primary thread's open scripts and end one, after which the server closes that script's open calls. The client asks for this in a `user.message`, and the agent might not comply.

**Every script on the threads reached.** A `user.interrupt` event ends all open scripts of the threads it reaches and closes their open calls. It is broader than the request above, and it is the event to send when a script must end.